Compliance, audit and regulated environments matter to more than one group in the Model Context Protocol (MCP) community. For these shared topics, joint sessions and cross-posting are arranged where appropriate. The groups involved are the Financial Services Interest Group (FS-IG) and the MCP Enterprise Interest Group, whose charter lists the FS-IG among its related Interest Groups.